**Reusing a Claude Tag gateway's address for an authorization server**

If an admin enters a connected gateway's address as the token endpoint in Claude Tag's **Connect an authorization server** dialog, the dialog responds: "That address is already connected as a gateway. Enter your authorization server's own addresses, or remove the gateway first." Allowing the overlap would let a token meant for the gateway be replayed to the server as a grant. The rule behind it in **Federated agent access** is that, within one organization, an address is either a gateway or a token endpoint, never the two at once.